A non-lawyer using Anthropic's employment-legal plugin must give an explicit yes to the question of attorney review before an external-response draft is produced. Claude is instructed to check the role under `## Who's using this` in the plugin's CLAUDE.md first, whenever the content answers an EEOC, DFEH or state agency charge, a demand letter from plaintiff's counsel, a regulator, or any formal complaint. This check is the consequential-action gate of the internal-investigation skill in the claude-for-legal repository.